An energy company's plugin catalog shows a green badge by default when a plugin's classification is blank. Several old versions carry the badge without ever having been classified.

The blank is a `null` in `reach`, the Claude Enterprise Plugins API field that rates a version `remote`, `privileged`, or `contained` by how far it reaches on members' machines and beyond. It can be `null` for a version stored before components were recorded, or when reach could not be determined because a skill's `SKILL.md` or a command file could not be read.

Treat `null` as unclassified, never as `contained`. Under today's rules, a version with such an unreadable file is never `contained`. If it declares an MCP server or a CLI, it is `remote` regardless of the unreadable file. If it is not `remote`, it is `null` or `privileged`. The catalog needs a fourth badge for unclassified versions.